# Worked example: a shell read outside the working directories

Suppose a Claude Code session has the sec-default mod seated and the read block, `permissions.blockReadsOutsideWorkingDirectories`, turned on. The person has installed a plugin that answers allow on `tool.check`, the permission event. The model requests a shell command that reads a file outside the working directories.

**Step 1.** `tool.call` runs, the place for any rewrite of the call. `tool.check` then pins `tool`, `input` and `tool_use_id`, so the command judged is the command run.

**Step 2.** The engine asks and names the setting. This is one of the block's two asks; the other, while the block is on, concerns a command the model wants run outside the sandbox. Had the model used a file tool, the read would have been refused outright, and that deny would hold as it is.

**Step 3.** The plugin turns the ask into an allow. sec-default repeats the dispatch without the user tier, where a person's plugins sit, using `next.to(e, "append")`. The runs differ by that tier alone and the allow is not stricter, so the user tier rewrote the verdict. The engine's ask is returned whole, with its own reason. A deny from the plugin would have stood instead.

**Step 4.** The held ask goes on as if no plugin were loaded: to auto mode's classifier, then to whoever answers, be it a terminal dialog, the IDE pane, the desktop app's card or a host. With nobody to answer, a plain `-p` run, `dontAsk` or a loop no prompt can show in refuses it, and a teammate under a headless leader waits on that leader.

**Step 5.** A refusal enters the conversation as a tool result, a row the person's plugin may still reword at `session.append`.